A program can hold a traced client and an untraced client side by side when it uses the Anthropic TypeScript SDK. A batch script that classifies support tickets might send its main calls through the traced one and its throwaway test prompts through the other. Both behaviors come from one constructor option, `openTelemetry`: pass `false` to switch OpenTelemetry tracing off, or pass a configuration object to shape it.

```typescript
const scratchClient = new Anthropic({ openTelemetry: false });
const mainClient = new Anthropic({
  openTelemetry: { tracerProvider: provider, traces: { contentMode: "content" } },
});
```

`provider` stands for the application's OpenTelemetry tracer provider.